**A teammate swapped our Claude moderation helper for a "with definitions" version. Did that change anything besides the name?**

Yes, it changed the category input. Anthropic's Python examples for Claude have `moderate_message`, which receives an `unsafe_categories` collection of bare names, and `moderate_message_with_definitions`, which receives `unsafe_category_definitions`, a dict pairing each category with a detailed definition. Each function turns its input into prompt text differently:

```python
# moderate_message(message, unsafe_categories)
unsafe_category_str = "\n".join(unsafe_categories)

# moderate_message_with_definitions(message, unsafe_category_definitions)
unsafe_category_str = "\n".join(
    f"{category}: {definition}"
    for category, definition in unsafe_category_definitions.items()
)
```

With the second function, Claude reads the category names and their definitions together. Any call site that still passes a list of names must now pass the dict, since the function calls `.items()` on it.